# Approving file deletion across scheduled runs

A scheduled task in the Claude tab of Claude Desktop on third-party (3P) that deletes files can be approved once for a limited period. Two conditions apply: the folder must be one chosen on the task itself, and the task's permission mode must not be **Auto**. The approval reaches the folder's subfolders too and ends on the date displayed. Its length is the number of days in the administrator's time limit where one exists. Otherwise the deletion prompt offers **Allow for 30 days**.